**Briefing: how TextToQuant questions a backtest result**

*Subject.* TextToQuant is a Claude marketplace plugin that tests plain-English trading strategies on real market data. This briefing covers the features that examine how far a result from such a backtest can be relied on.

*Flags on the report.* Graded reports from TextToQuant carry honesty flags. Zero fees, missing stops and thin sample are the examples named in the plugin's listing, which says that their purpose is to keep a result from being over-trusted.

*Stress testing.* A strategy can be put through four kinds of check: parameter sweeps, walk-forward tests, multi-asset checks and an overfitting verdict. The verdict draws on two measures, Deflated Sharpe and PBO.

*Locating the edge.* The listing describes one capability as seeing "where the edge lives." TextToQuant does this by splitting a strategy's performance in two ways, by market regime and by indicator context.

*Comparing and combining.* Variants of a strategy can be set side by side for comparison. Users can also build multi-asset portfolios in which capital is shared.

*Summary of layers.* The flags come with the graded report and mark conditions such as a thin sample. Stress tests and the overfitting verdict probe the strategy itself, while the regime and context breakdowns show the circumstances in which its performance arose.